`SKILL.md` is the only required file in a custom skill for Claude, which takes the form of a directory. It holds the skill's instructions along with YAML frontmatter. Everything else in the directory is optional: additional `.md` files for documentation or guides, a `scripts/` folder for executable code, and a `resources/` folder for templates and data files.

```
skill_name/
    SKILL.md        # required
    *.md            # optional
    scripts/        # optional
    resources/      # optional
```